**Why can't I pass my Pydantic model to `beta.messages.count_tokens()`?**

`output_format=Order` works for me on `messages.count_tokens()` in the `anthropic` Python SDK 1.x. I expected the beta method to mirror it.

**Answer:** The two token-counting methods differ here. `beta.messages.count_tokens()` never accepted a class: it only ever took the dict form of `output_format`, and in 1.x it has no `output_format` parameter at all. The non-beta `messages.count_tokens()` does still take a type. On the beta method, supply the schema through `output_config`, where `Order` is your Pydantic model:

```python
client.beta.messages.count_tokens(..., output_config={"format": {"type": "json_schema", "schema": Order.model_json_schema()}})
```